Type checkers, linters, tests and runtime errors give deterministic signals that Claude in Claude Code already observes when checking its work, as Delba de Oliveira wrote on July 22, 2026. They cover only part of the job, and the checks Claude cannot infer fall to the developer to do by hand. That manual remainder is what can be turned into a verification loop, where Claude itself checks and tries to fix the result. Checking of this kind before an agent responds is called verification.